Every Friday, an operations manager at a logistics firm spends an hour explaining to an AI agent how she wants her weekly status report laid out. She would like to write the method down once and have the agent reuse it.

An Agent Skill fits this need. It is an organized folder of instructions, scripts and resources, built around a SKILL.md file, that an agent discovers and loads on demand. Anthropic's article "Building agents with Agent Skills" gives five steps for creating one:

1. Identify a task you repeat, which here is the status report.
2. Write SKILL.md, with a name, a description of what the skill does and when to use it, and step-by-step instructions.
3. Add the scripts and reference files that the instructions point to.
4. Install the skill.
5. Test it on real tasks, and refine the description if it doesn't trigger.